**Q: Why does `claude plugin eval` seem to run each of my test cases both with and without my plugin, and can I turn that off?**

That is the default behavior in Claude Code. Every case runs with your plugin and also without it, and the runs without it form the no-plugin baseline. The `Δ` figure compares your plugin's runs against that baseline, which shows what the plugin contributes. Cases that resume a transcript through `context.history_file` are an exception and run one arm by default.

In the JSON result, the baseline runs are under `cases[].arms.without`. To skip the baseline runs, pass `--ablation none`:

```bash
claude plugin eval . --ablation none
```

Each eval run is a real model call that counts against your plan's usage or your API bill.